"A B2B SaaS processor has almost nothing in common with a consumer app controller." That contrast is the privacy-legal plugin's illustration of how much privacy practice differs between companies, and it explains why setup first determines which kind the company is. The wider goal is to learn the team's own way of working: the regulations that really apply, the terms it accepts or refuses in a data processing agreement (DPA), and its standard for a good privacy impact assessment (PIA). This is the stated purpose of the cold-start-interview skill in anthropics/claude-for-legal.